A systems administrator at a university has been asked to hand a credential to a colleague whose weekly job will read which connectors staff want in claude.ai. She has several keys on file and needs to know which kind will be accepted.

The job calls List Connector Requests (`GET /v1/organizations/connector_requests`), which takes two kinds of credential. One is an Admin API key with either the `read:connectors` scope or the `read:org_audit` scope. The other is a Compliance Access Key with the `read:compliance_org_data` scope, and that scope is accepted only while the Compliance API is enabled. An Admin API key with `read:connectors` does not carry that condition.

Whichever key she picks, the colleague's requests must also send `anthropic-beta: ce-connectors-2026-09-16`. The endpoint belongs to the Connectors API, which is in beta and available to Claude Enterprise organizations only.